`count_tokens` is what the Claude Cookbook guide "Cost Optimization on the Claude API" uses to size an agent's fixed prefix, meaning its system prompt plus its tool schema. The guide's Python notebook, which uses Anthropic's Python SDK, runs it at the end of the cell that defines the Acme Insurance claims adjuster agent's prompt and tools. The result shows what the prefix weighs before a single user turn is added.